**Why did my loop tell Claude "No call is running." in the same message that started a test run?** *The response had `wait` listed before `run_tests`, and I handle calls top to bottom.*

You answered the `wait` call too early. Anthropic's Python tutorial for async tools on the Claude Messages API goes over a response's calls twice. The first pass starts or answers the other tools and skips `wait`:

```python
case "wait":
    pass  # Answered after every new call has started
```

Only after all new calls have started does the loop pick the wait answer and attach it to each wait call. At that point its record of running background calls includes any started by the same response. In your example, if no late result was ready, the answer becomes the "No news" text, which reflects that a call is running.